`nullable` needs replacing in schemas sent to Claude Opus 5.6 for structured outputs or strict tool use. Most keywords that aren't part of JSON Schema return a 400 error on this model and have to be removed. The substitute for `nullable` is an `anyOf` with two entries: the original schema and `{"type": "null"}`. A change to a tool's schema counts as an edit to the conversation, and Claude Opus 5.6 conversations need to be append-only, so the change belongs in new conversations where possible.